**`skills` and `plugins` (Claude Agent SDK)**

`skills` is the Claude Agent SDK option that controls which skills load into a session, and `plugins` is the option that controls which plugins load. Each has a single name shared by TypeScript's `Options` and Python's `ClaudeAgentOptions`. The working directory also matters for skills, because Claude Code reads `cwd` to determine where session skills are discovered.